A moving company's CRM exports depots as `NORTH`, while its dispatch tool writes `North`. The developer who copies both into labels on Claude projects expected them to be treated as one depot.

Project tags in the Admin API (beta, header `ce-project-tags-2026-10-09`) are matched exactly. A name sent in `tags` must be identical to a tag key's `key`, letter case included, so `Depot` does not match a key named `depot`. Values are compared the same way, which makes `NORTH` and `North` two values. The same text in two Unicode forms, as can happen with an accented depot name, also counts as two values.

The fix is in the sync code. It reads each `key` from `GET /project_tag_keys` and sends it as returned, and it converts values to one agreed case and one Unicode form before sending them.